**Email to a manager: what the sixty dollars does and doesn't approve**

Subject: Approval for latency measurement on the invoice assistant

Hi Dana,

I'd like sixty dollars for an unattended run of `/claude-api latency-optimize`, the subcommand that looks for ways to shorten the wait in our Claude API application. You asked what you would be agreeing to.

**The ceiling is firm.** A budget I name is consent to spend up to that amount only, and the two hours I'll give it are also a limit. The run states which credential variable and base URL its calls use. If you decline, I can start it without a budget: it does the unbilled work and leaves the paid part as a single step ready for approval.

**Our cost per task is a separate matter.** The sixty dollars covers timing runs. It is not a per-task cost limit. Since I won't name one or say speed at any price, the limit the run works under is no extra cost per invoice.

**Paid changes wait for a decision.** When I'm present and tell the subcommand "make it faster", it treats that as a request for changes and edits the code rather than asking whether to. Anything that costs money is handled differently: it arrives as a proposal with a price and is written in only after a cost limit covering it has been chosen.

**Fast mode is one of those.** It is a paid way to reduce latency, acting on the time spent producing output (output tokens ÷ output speed). Reducing output tokens moves that same term with no added cost, so we have a second option to measure. Adding no cost is about dollars; our eval still has to confirm that answers held.

Thanks,
Marco